Opening Claude on his iPad, a choir director notices that a project he had grouped under "Spring concert" is listed with his pinned items, an app from that group is missing, and older chats are out of view.

This is how the side menu in Claude for iOS behaves for users of the new look, the beta layout on Free, Pro, Max, and Ultra plans. Projects added to a section (a group under the user's own heading) appear with pins, and apps don't appear in sections. Touching and holding an item moves it up, down, or into a section. Tapping "View all" or "Show more" shows older chats.

The menu requires iOS 26 or later and the latest app version, and it's rolling out gradually. To turn it off, he switches back to the old look on his computer.